A camping supply store's developer wants to cap how many tools the shopping agent may call in a test where the shopper asks for a tent, a stove, and a lantern in one message. He is unsure what number is fair and what counts toward it.

The `expected` key for this in the `commerce-evals` case shape is `max_tool_calls`. The skill, which belongs to the commerce-builder Claude Code plugin in anthropics/commerce-agents, says to set it from what a well-behaved agent needs. Two details affect his count. A multi-item request fans out several searches in one round, so the limit has to leave room for those searches. The turn's `present_suggestions` call is not counted, so he adds nothing for it. Like every `expected` key other than `rubric`, `max_tool_calls` is checked by a code grader.